Where does the connection actually begin? An admin at a company selling a Claude-powered bookkeeping helper to small shops wants staff prompts protected like shop owners' prompts, and is unsure which account to start from.

The starting point is the customer side. For Enterprise Frontier Safeguards (EFS), in beta on Claude Platform, staff use lives in an internal organization that is either created or linked in the Verification Portal (https://portal.anthropic.com):

1. Read what getting access to EFS changes and how to keep protected health information (PHI) out of EFS.
2. In the portal, select the organization that carries customers' traffic.
3. Under **Programs**, find the **Enterprise Frontier Safeguards** card and follow its setup steps.

Opening the portal with the unlinked internal organization can block the link. The finished link can't be undone, so the admin should be certain which organization is being joined.